A 409 from `ant apply` while setting up the Slack Managed Agents bridge in anthropics/claude-quickstarts leaves the agent uncreated too, because the environment step comes first. There are two ways out, since `ant apply` cannot adopt a resource that already exists. To get a new environment, edit `name` in `environments/slack-assistant.yaml` and run `ant apply agents environments` again. To reuse the old one, delete that file, put its ID in `.env` as `CLAUDE_ENVIRONMENT_ID`, and run `ant apply agents`. The conflict arises because names are unique per workspace and someone, usually through the old `agents/setup.sh`, already created `quickstart-slack-assistant-env`.